`Tap List Formatter (by Anthropic AI)` is what a brewery's web developer first types as the label for her bundle of beer-menu instructions. She likes that it credits the company behind the model.

That bundle is an Agent Skill on Claude Platform, and the label belongs in the `name` field of the YAML frontmatter in `SKILL.md`. Her draft fails on several counts. A Skill's `name` may contain only lowercase letters, numbers and hyphens, which rules out the capitals, the spaces and the parentheses. It also cannot contain either reserved word, `anthropic` or `claude`, so `anthropic-tap-list` and `tap-list-claude` would fail as well, even though their characters are all allowed.

```yaml
name: formatting-tap-lists-2
```

This version passes: every character is a lowercase letter, a digit or a hyphen, no reserved word appears, and it is well under the 64-character maximum.